**`/plugin`, `/skill-doctor`, `/doctor` and `/usage`**

The `/plugin` panel, `/skill-doctor`, `/doctor` and `/usage` are the four places where Claude Code shows a user whether they still use a plugin. Each is a command typed at the Claude Code prompt, in a session on the user's own machine. A plugin author with teammates as users can ask them to run these commands, since Claude Code does not report usage back to the author.